Three levels of precision are possible when telling Claude's web tools which sites count: a whole domain, one subdomain, or a path. The whole domain, `example.com`, brings subdomains like `docs.example.com` with it. Naming just `docs.example.com` leaves out the parent and siblings such as `api.example.com`. A path like `example.com/blog` covers `example.com/blog/post-1`, but only web search supports this. Web fetch matches by domain, and a path-bearing entry matches nothing there. In the Claude API, such entries go in `allowed_domains` or `blocked_domains`.